An issue-tracker product has a Go function that asks Claude to summarize open tickets. Its author started a timed record for the function, but the Claude call doesn't show up beneath it. Looking closer, he had discarded the context returned at the start and passed the older one along.

To nest an Anthropic Go SDK call under your own OpenTelemetry span (a timed record of one operation), start the span, defer its end, and give the returned `ctx` to the SDK call:

```go
ctx, span := otel.Tracer("my-service").Start(ctx, "summarize_issues")
defer span.End()

message, err := client.Messages.New(ctx, params)
```

`"my-service"` names the tracer and `"summarize_issues"` names the span, while `client` and `params` are his existing client and request. With the new `ctx` passed through, his span contains the SDK span, which in turn contains the Claude API span.